**Memory stores on a self-hosted Claude Managed Agents server**

Memory stores on a self-hosted Claude Managed Agents server are synced by your own workers. Those workers need preparation for the job, and the preparation is the same as the one used for memory stores in self-hosted sandboxes. Check this difference if any agent that you move from the hosted service uses a memory store.